**`SELF_HOSTED_RUNNER_BG_RESULT_GRACE_MS`**

`SELF_HOSTED_RUNNER_BG_RESULT_GRACE_MS` sets how many milliseconds the Claude Code self-hosted runner considers a session busy after a background task finishes while the follow-up turn that reads the result hasn't started. The default is `30000`. The runner, which executes cloud sessions on your hosts, reads this setting from the environment only. A value of `0` or an unusable value falls back to the default, so the hold can't be turned off. It requires Claude Code v2.1.228 or later; self-hosted environments are in public beta on Team and Enterprise plans.